**Marking a tool argument as required in Go**

An order lookup tool is useless without an order number, so its schema should say that the argument is mandatory and explain what it holds. With the beta tool runner in the Anthropic Go SDK, which runs Claude's tool use loop automatically, both details are written on the input struct itself, and the SDK derives the schema from them. They go in the field's `jsonschema` tag, next to the `json` tag that names the field:

```go
type LookupOrderInput struct {
    OrderID string `json:"order_id" jsonschema:"required,description=The order number"`
}
```